An observability engineer named Petra opens her Claude Code dashboard and finds the panel that filters model names on `[1m]` empty, while a query on response IDs is missing some rows. Her collector also drops offline now and then.

Claude Code 2.1.347 (December 14, 2026) changed its OpenTelemetry `claude_code.llm_request` spans, the trace records for model requests. The attribute `gen_ai.request.model` drops the `[1m]` tag, so Petra should remove it from her filter. The attribute `gen_ai.response.id` is now the message ID and is absent on failed requests, so her query must allow for spans without it.

The release helps with the collector too. It added retries to OpenTelemetry exports over HTTP when the collector can't be reached, along with support for IPv6 addresses and `user:password@` in endpoints.